**Four ways to filter tool results as URL sources**

Tool results can supply fetchable URLs to the Claude API web fetch tool (beta Messages endpoint) in full, not at all, from selected tools, or from everything apart from selected tools. Those four behaviors correspond to the `type` values `"all"`, `"none"`, `"only"` and `"except"`, and the last two also carry a `tools` array naming the tools. Inside `url_sources`, both `client_tool_results` and `server_tool_results` accept any one of the four.

```json
"url_sources": {
  "server_tool_results": {
    "type": "except",
    "tools": [{"type": "tool_reference", "name": "web_fetch"}]
  }
}
```